`-newkey rsa:2048` appears in both key-generating commands that Anthropic gives for provisioning an MCP tunnel manually (Claude Platform research preview), so the CA and the server certificate each have an RSA 2048 key. Their lifetimes differ. The self-signed CA, with subject `/CN=mcp-tunnel-ca`, is created with `-days 3650`. The server certificate, with subject `/CN=${TUNNEL_DOMAIN}`, is signed by that CA with `-days 90`.

```bash
openssl req -newkey rsa:2048 -nodes \
  -keyout data/tls.key -out /tmp/server.csr \
  -subj "/CN=${TUNNEL_DOMAIN}"
```